A seed-managed marketplace in Claude Code gets new content from the person who maintains the seed image, so ask that person to update it. The name refers to a plugin marketplace, or catalog of installable plugins, that an operator pre-populated through `CLAUDE_CODE_PLUGIN_SEED_DIR`. Claude Code treats it as read-only: `claude plugin marketplace update <name>` fails on it, and a bulk `marketplace update` skips it.